**Looking for the old science app**

After a season of fieldwork, an ecologist sits down at a new laptop and searches for the desktop program where she analyzed last year's survey data with Claude. She can't find a way to get back into it and worries about her earlier analyses.

The program she remembers is the standalone Claude Science desktop app, and it has closed. Claude Science has moved into Claude, where it is now something she turns on. Because she used the old app, she can add her work to Claude at https://claude.ai/move-claude-science, and a migration FAQ is available for her questions about the move. Once Claude Science is on, Claude writes and runs Python code, R code, and shell commands for her analyses, in Anthropic's cloud by default.